**In our Java client I've always set `maxTokens` just above the longest JSON we've ever received. Does that rule carry over to Claude Opus 5.6?**

That margin is too tight. With structured outputs or strict tool use, a Claude Opus 5.6 response can use more output tokens than it returns, so the size of the JSON that you see understates what the response needs.

Estimate the output that you expect, count thinking in that estimate, and allow about twice as much. If thinking plus JSON comes to roughly 3,000 tokens, set the limit near 6,000. The parameter is `max_tokens` in the Messages API, `maxTokens` in the Java and PHP SDKs, and `MaxTokens` in the C# and Go SDKs.